**Q: Just flipped "System assigned" on for my Container App. Should I write anything down before heading to the Claude Console?**

Yes, the identity's **Object (principal) ID**. That GUID is what your Anthropic federation rule matches during Workload Identity Federation with the Claude API, and Microsoft Entra ID puts it in both the `sub` and `oid` claims of the token.

You'll find it on the resource's **Identity** page in the Azure portal, the same place where you turn on a system-assigned identity or attach a user-assigned one. Had you chosen a user-assigned identity, you would read the Object (principal) ID from the **Overview** page of the managed identity resource. A managed identity has only a service principal in Entra, so it has no app registration to look up.